System prompt overhead for the earlier computer use tool versions, the beta `computer_20251124` and `computer_20250124`, is 466–499 tokens. On top of that, each tool definition costs about 735 input tokens, a figure measured with `computer_20250124`. Neither number applies to `computer_toolset_20260801`, the toolset version of Claude's desktop-control tool, which adds about 4,500 input tokens to a request with its default members.